**Git providers setting in Claude Code on the web**

Git providers is a setting in Claude Code on the web that was added in Claude Code 2.1.334. It is off by default. Owners on Team and Enterprise plans can use it to limit which GitHub organizations and which personal GitHub accounts can be linked to their organization. Claude Code is Anthropic's agentic coding tool.